**How to override layout defaults when starting Zoom Client View**

Layout settings for Client View, the full-page mode of the Zoom Meeting SDK for Web, are options of `ZoomMtg.init()`. That call has a fixed place in the startup sequence shown by the Zoom plugin's Client View skill. First check the browser with `ZoomMtg.checkSystemRequirements()`, and set the CDN path if that optional step applies. Next preload the WebAssembly modules, load the language resources, and call init inside the `ZoomMtg.i18n.onLoad()` callback. `ZoomMtg.join()` then goes inside init's `success` callback.

```javascript
console.log('Requirements:', ZoomMtg.checkSystemRequirements());
ZoomMtg.preLoadWasm();
ZoomMtg.prepareWebSDK();
ZoomMtg.i18n.load('en-US');
ZoomMtg.i18n.onLoad(() => {
  ZoomMtg.init({
    leaveUrl: '/meeting-ended',
    defaultView: 'multiSpeaker',
    sharingMode: 'fit',
    videoDrag: false,
    showPureSharingContent: true,
    success: () => {
      // build the join payload and call ZoomMtg.join() here
    },
    error: (err) => console.error('Init failed:', err)
  });
});
```

Four defaults are changed here. `defaultView` moves from `'speaker'` to `'multiSpeaker'`, with `'gallery'` as the third accepted value. `sharingMode` moves from `'both'` to its only alternative, `'fit'`. `videoDrag`, which enables dragging video tiles, is normally true. `showPureSharingContent`, which prevents overlays on shared content, is normally false.

Options left out keep their defaults. `showMeetingHeader` (meeting number and topic), `videoHeader` (the video tile header), `isLockBottom` (show or hide the footer) and `screenShare` (browser URL sharing) stay true, while `audioPanelAlwaysOpen`, which keeps the audio panel open, stays false.